Finding a Claude profile that impersonates someone, shares personal information, or otherwise violates the profile rules leaves you two ways to tell Anthropic. Trademark and copyright concerns go through Anthropic's reporting form, which is also the route when the profile won't open for you. For other violations on Claude profiles (a beta feature on Ultra plans), use the profile page itself: click the three dots, choose "Report," and complete the steps shown.